**What "[Stopped after 10 tool-use turns]" means**

Output ending in `[Stopped after 10 tool-use turns]` signals that Claude's final response still asked for tools and the example Kotlin client for the Model Context Protocol (MCP, version 2025-11-25) left them unexecuted. Any text in that last response is still included above the notice. When the final response contains no tool request, the notice is omitted. The number in the message comes from the constant `MAX_TOOL_TURNS`, the cap on the loop inside `processQuery`.

```kotlin
// wantsTools is true when the last response contains a tool-use block
if (wantsTools) finalText.add("[Stopped after $MAX_TOOL_TURNS tool-use turns]")

return finalText.joinToString("\n")
```